For Anthropic to know which end customer a Claude API request was made for, each request has to name that customer's user profile. Leaving the ID off means the traffic is attributed to no end customer, while sending a badly formed or unknown value gets the request rejected with a `400`. The correct value is the profile's `uprof_` ID rather than your own customer ID, and the place to send it is the `anthropic-user-profile-id` header.